A recruiting assistant ranks large batches of applications with a slow tool. Its developer caches the tool list to save on repeated requests, and wonders which of the extra settings used on the other tools can be copied onto the entry that lets Claude pause for results.

That entry is the wait tool (`wait_20261101`) of async tools on the Claude Messages API, supported by Claude Opus 4.8 and newer models. One general property carries over: `cache_control`, used for prompt caching, is optional on the wait tool just as on any tool.

None of the other optional tool properties do. Adding `allowed_callers`, `eager_input_streaming`, `defer_loading` or `strict` makes the API return a 400 error. The developer therefore writes the entry by hand, adding `cache_control` only if wanted:

```json
{ "type": "wait_20261101", "name": "wait", "max_wait_seconds": 600 }
```